**Why plugin versions are bumped automatically in anthropics/financial-services**

Update delivery to users who already have a plugin installed is gated by that plugin's `version`, set in `.claude-plugin/plugin.json`. The anthropics/financial-services repository automates the increment: a branch gets one patch bump in total rather than one per commit, leaving it exactly one patch ahead of `main`. A `pre-commit` hook does the bumping. It needs neither Husky nor Node, and `check.py` installs it on its own with:

```
git config core.hooksPath .githooks
```